Someone about to draft a status doc from exported analytics, or a report from a set of results, can look at the numbers first. Uploading them as a CSV at claude.ai, on web or desktop, gives the Claude app what it needs to build a chart and point out what cuts against the expected story, which the writer then verifies. Any data that is about to be written up is a fit for asking Claude to chart it and flag surprises.